**Steps of the ephemeral-to-persistent switch in MCP SEP-2322**

The ephemeral-to-persistent switch moves a tool from stateless handling to Tasks. Model Context Protocol SEP-2322 (Multi Round-Trip Requests, Final, created 2026-02-03) gives it four steps:

1. The client sends a tool call with task metadata.
2. The server replies with `inputRequests`, which terminates that original request.
3. The client sends a new, completely independent tool call containing `inputResponses` and the task metadata.
4. The server returns a task ID and processes the request in the background. Everything afterward uses the Tasks API.

Later protocol revisions appear in the current specification, not in the SEP.